Appending a new beta value next to the old one is the wrong way to migrate Claude Managed Agents memory store code. Take an application that passed `managed-agents-2026-04-01` through `betas` on its memory store calls. On July 2, 2026, a replacement header was introduced for those endpoints, and sending it together with the old value produces a `400` error. The fix was a substitution: the old entry comes out, and `agent-memory-2026-07-22` goes in as the value for memory store requests.